Claude Code was used by one Delivery Hero team to overhaul a design system across 100 UI components. The Claude customer case study on Delivery Hero says the task would have taken an engineer at least a week and that Claude Code finished it in minutes. At the company, Claude Code supports engineers' exploratory work, alongside Herogen, an autonomous agent designed to complete tasks on existing code.